`extra_headers` on `messages.create` is where the Anthropic Python SDK receives the project ID for an Enterprise Frontier Safeguards (EFS) request on Amazon Bedrock. Install the latest SDK version and its Bedrock package first. The `AnthropicBedrock` client for `bedrock-runtime` calls `InvokeModel`, which reads the end customer's project from the `X-Amzn-Bedrock-ProjectIdentifier` header. The SDK's workspace ID argument doesn't name the project.

```python
from anthropic import AnthropicBedrock

client = AnthropicBedrock(aws_region="us-east-1")

message = client.messages.create(
    model="us.anthropic.claude-fable-5-2",
    max_tokens=128,
    messages=[{"role": "user", "content": "Hello"}],
    user_profile_id="uprof_011CZkZCu8hGbp5mYRQgUmz9",
    extra_headers={"X-Amzn-Bedrock-ProjectIdentifier": "proj_abc123def456"},
)
```